Consider a chatbot that has been running on a previous Claude version and whose maintainers now want one of the latest models, such as Claude Opus 5.6 or Claude Fable 5.2. Their starting point is an older model and their goal is a current one. Anthropic writes documentation for exactly that transition, and it appears on Claude Platform under the name "Migration guides".